Transcripts persist until you delete them, because sessions in Claude Managed Agents are stateful resources. All Managed Agents sub-features are also ineligible for HIPAA. Both points hold for async tools, the beta feature in which an agent keeps responding while its tool calls run. Async tools are likewise not eligible for zero data retention (ZDR), except in the case of self-hosted Managed Agents under Legacy ZDR.